A user of a third-party (3P) Claude Desktop deployment who picked Quit at the approval prompt saw the app close and the question return on the following launch. Only Allow put the pending settings into effect, and they applied as a whole. Version 1.32352.0, dated 2026-08-17, introduced this all-or-nothing handling for approval-requiring settings from a bootstrap URL that was locally configured rather than device-managed.